A tool loop that stops at the first tool request in a reply can miss the others, because Claude Sonnet 5.5 may ask for several tools in the same assistant turn. Correct handling on the Claude API runs all of them and sends the results together in a single user turn. The Claude Cookbook's extended thinking example covers these parallel tool calls in Python by collecting every `tool_use` block first and then iterating:

```python
tool_use_blocks = [block for block in response.content if block.type == "tool_use"]
for tool_use_block in tool_use_blocks:
    print(f"Tool name: {tool_use_block.name}")
```